Market share, as defined in `calculation-standards.md` of the pitch-deck skill (Pitch Agent plugin, in Anthropic's GitHub repository anthropics/financial-services), is a segment's size expressed as a percentage of the whole market:

```
Market Share = (Segment Size ÷ Total Market Size) × 100
```

The formula serves to verify a share already stated in source data. The file's example takes an online segment of $18bn claimed to be 28% of a $65bn total market, and the calculation returns 27.7%, which is accepted as approximately 28%.